**Q: We hooked up a new connector last week, well after I'd finished setting up the corporate-legal plugin. I really don't want to sit through the whole interview again. Am I right that there's a way to refresh only the integrations list?**

Yes. Run the setup skill with the `--check-integrations` flag:

```
/corporate-legal:cold-start-interview --check-integrations
```

With that flag, the cold-start-interview skill in Anthropic's claude-for-legal repository tells Claude to skip the interview. Claude is to re-run only the `What's connected?` check from Part 0, the opening part of the interview that covers role and integrations. It then rewrites the `## Available integrations` table in the plugin's config file, `~/.claude/plugins/config/claude-for-legal/corporate-legal/CLAUDE.md`.